**Briefing: Claude Code defaults for `claude -p` and the Agent SDK after versions 2.1.301 and 2.1.302**

Claude Code is Anthropic's agentic coding tool. Two consecutive releases changed how it behaves when it is started with `claude -p`, through the Agent SDK, or in unattended retry mode.

*Permission mode.* Version 2.1.302 changed `claude -p` and Agent SDK sessions that set no permission mode so that they start in `default` mode in three situations: on third-party providers, with telemetry off, or on a fresh install. An explicit flag keeps auto mode, the mode in which a classifier checks tool calls:

```bash
claude -p --permission-mode auto
```

*Fork subagents.* Subagents of this kind are requested with `subagent_type: "fork"`. They were already on by default in the terminal, and 2.1.302 extended that default to `claude -p`, the Agent SDK, the desktop app and VS Code. Setting `CLAUDE_CODE_FORK_SUBAGENT=0` turns them off. `claude mcp serve` never offers them.

*Foreground and background.* In `claude -p`, the Agent SDK, the desktop app and VS Code, the Agent calls that a subagent itself makes were changed in 2.1.302 to run in the foreground by default. The same release made the desktop app and VS Code always run the main conversation's subagents in the background, matching the terminal, where previously those two surfaces let Claude choose.

*Usage limits.* Unattended retry mode is controlled by `CLAUDE_CODE_RETRY_WATCHDOG`. Version 2.1.301 gave it a companion variable, `CLAUDE_CODE_RETRY_WATCHDOG_MAX_USAGE_LIMIT_WAIT_MS`, so that a request that meets a usage limit resetting too far away is ended instead of left waiting.